Operating a Hostinger VPS involves firewalls, snapshots and monitoring, and Claude can control all three from within Claude Code. The user does not need to leave the coding environment or install a local server, since the work goes through Hostinger's remote MCP server. VPS control is one of the capabilities of the Hostinger Connector plugin.